Elif has been a Member of the Model Context Protocol (MCP) project for more than six months and does much of the review work on one SDK. She wants merge rights there and is unsure whose backing she needs.

The fitting role is Maintainer, the steward of a named area such as an SDK, a tool or a docs area. A Maintainer nominee needs 1 Maintainer or Core Maintainer as sponsor, and the Core Maintainers approve the nomination.

The next rung works differently. Core Maintainer, the project-wide technical leadership role, is not reached through one sponsor. A candidate is nominated by a majority of Core Maintainers and approved by Lead Maintainers, who hold the founding role and may instead appoint someone directly. For now, Elif needs one Maintainer or Core Maintainer to confirm support in her nomination thread.